**Q: I want my Claude Agent SDK agent to act like a senior Python dev and follow a style guide. Is pasting that into each task prompt my only choice?**

There is an option for it: a custom system prompt, set on the agent's options object separately from the task `prompt`. The field is `system_prompt` in Python and `systemPrompt` in TypeScript.

```python
options = ClaudeAgentOptions(
    allowed_tools=["Read", "Glob"],
    permission_mode="acceptEdits",
    system_prompt="You are a senior Python developer. Always follow PEP 8 style guidelines.",
)
```

The TypeScript equivalent, inside the argument to `query`:

```typescript
options: {
  allowedTools: ["Read", "Glob"],
  permissionMode: "acceptEdits",
  systemPrompt: "You are a senior Python developer. Always follow PEP 8 style guidelines."
}
```

The system prompt sits next to the pre-approved tools and the permission mode on the same object.